**Q: Git shows no diff on `deployments/nightly.md` and nobody touched it in the Console, yet `ant apply` won't apply it. Where do I look first?**

Start with the CLI version:

```sh
ant --version
```

Some versions of Anthropic's `ant` before 2.18.0 read the `async_tools` field in a Managed Agents deployment's response as an edit, and refuse the deployment for a change that never happened. Upgrade to 2.18.0 or later. On Linux, WSL and macOS, running the install script again upgrades it:

```sh
curl -fsSL https://platform.claude.com/install/ant.sh | sh
```

A refusal on 2.18.0 or later can have another cause: the deployment was paused or unpaused since its last apply. That case needs `--force`, added only after checking that nobody made other changes.